**The `anthropic` package on PyPI**

`anthropic` is the PyPI name of the official Python SDK for the Claude API, and its code lives in the GitHub repository anthropics/anthropic-sdk-python. The repository's CLAUDE.md describes the code there as the v1 line, which is built on `httpx2`. That line needs Python 3.10 or later, a minimum set by the `requires-python` field in `pyproject.toml`. The package installs with one command:

```sh
pip install anthropic
```